**When more rules stop raising a skill's pass rate**

You keep adding rules to an Agent Skill and its eval pass rate no longer moves. The skill might now be over-constrained, so experiment in the other direction: take instructions out and check whether scores stay level or rise. Run logs, called execution transcripts, suggest what to cut first, namely directions that send the agent into validation it doesn't need or intermediate outputs nobody uses. A short set of good instructions often beats an exhaustive one, which is the idea behind keeping the skill lean.